**Self-hosted sandbox and async tools**

*A colleague told me "self-hosted means no async tools." We use a self-hosted sandbox with Claude Managed Agents, so we're ruled out, correct?*

Your colleague merged two different things. The restriction applies to a self-hosted Claude Managed Agents *server*, which is not the same as a self-hosted sandbox. Async tools, the setting that lets an agent keep working while its tool calls run, should be left off in these environments:

- Amazon Bedrock
- a self-hosted Claude Managed Agents server
- any model that doesn't support async tools

A self-hosted sandbox isn't on that list. Confirm that you aren't on Bedrock or a self-hosted server, and check your model against the supported models in the async tools documentation.